**A session is moved into a project: does its past cost follow?**

Generally it doesn't. Usage recorded before a chat or session enters or leaves a project retains its original tag value, and editing the tag afterward has no effect on it either. Allow for some older usage, which is an exception following a move. Eligible Claude Enterprise organizations should plan for this when using beta Usage and Cost Analytics API reports that include chat and session tags.